Precedence and expiry are the two things to check when a script receives its Claude API OAuth token through the environment. On precedence, a leftover `ANTHROPIC_API_KEY` beats `ANTHROPIC_AUTH_TOKEN`, so the key has to be unset before the token is loaded. On expiry, the copied value is short-lived and nothing updates it, so lengthy jobs fetch a new one in time by repeating the command, which refreshes the token if needed. That command, in Anthropic's `ant` CLI, is `ant auth print-credentials --env`.